# Worked Example: A Stalled MVP

Consider a hypothetical founder who follows the MVP stage chapter of "The Founder's Playbook: Building an AI-Native Startup," a guide from Anthropic. Before release, she set retention benchmarks and Day 7 and Day 30 targets, as the chapter recommends. These are among her benchmarks for product-market fit, the point at which an identifiable group of users returns to a product, pays for it, or refers others to it.

She has now finished her third iteration cycle, and the numbers have not moved meaningfully toward those benchmarks. That meets the guide's condition of three or more cycles without meaningful movement, so its advice is to run a diagnostic with Claude before committing to a next step.

The diagnostic calls for three pieces of material, and she assembles each one. Her retention data shows whether users come back. Her user feedback records what those users have said about the product. Her original problem hypothesis states the problem she set out to solve when she began. She gives all three to Claude along with the guide's diagnostic questions.

The founder does not pick a direction in advance. The playbook's instruction is: "Let the answers determine whether you adjust, pivot, or return to the Idea stage." She therefore keeps all three options open until she has read Claude's answers, including the option of leaving the MVP stage and going back to the Idea stage.